**Thirty seconds of waiting, then an authentication timeout**

An app that waits 30 seconds for authentication and then reports `ERROR: Authentication timeout` shows a typical symptom of a missing Windows message loop. The chain of failure is short: Windows messages queue up, nothing dispatches them, the callback never fires, and the timeout follows. The Zoom plugin's Windows message loop guide uses this scenario, in which a Zoom Windows SDK app has just called `SDKAuth`, as its opening example of callbacks not firing.